`initial_events` is equivalent to posting events to the send events endpoint immediately after a Claude Managed Agents (beta) session is created. The content rules for each event match that endpoint's rules. Every event in the list is validated, persisted and given a server-assigned ID, following list order, and all of this finishes before the create response returns.